When only one kind of rate-limit group matters, such as web search or batch, a workspace's listing in the Claude API can be narrowed on the server side. The kinds available for filtering are `web_search`, `token_count`, `skills`, `model_group`, `files` and `batch`. Pass one of them to the beta List Workspace Rate Limits endpoint (`GET /v1/organizations/workspaces/{workspace_id}/rate_limits`) in the optional query parameter `group_type`, for example `?group_type=web_search`.